`claude_agent_sdk/chief_of_staff_agent/output_reports/hiring_decision.md` is a Markdown file in Anthropic's GitHub repository anthropics/claude-cookbooks. It sits in the chief of staff agent's folder, among the recipes for building agents with the Claude Agent SDK, and serves as a sample output report. Its title is "Budget Impact Analysis: Hiring 3 Senior Engineers", it is dated December 4, 2024, and it lists "Chief of Staff, TechStart Inc" as its author. TechStart Inc is a fictional company, and every figure in the report is made-up sample data.